A family business accountant sees that accumulated profits on the projected balance sheet rose by a different amount than the year's profit, and wants to know how the figure should move. Anthropic's 3-statement-model skill (model-builder plugin, anthropics/financial-services repository) includes a check for this among its Balance Sheet quality checks: Retained Earnings, abbreviated RE, must roll forward correctly from one period to the next. The skill states the roll-forward as:

```
Prior RE + Net Income - Dividends +/- Adjustments = Ending RE
```

Claude applies this check after populating the template. The calculation starts from the prior period's Retained Earnings, adds Net Income, subtracts dividends, and adds or subtracts any adjustments. The result should equal the ending Retained Earnings, so dividends or adjustments can account for the gap that the accountant noticed.